Anthropic's "How to scale agentic coding across your engineering organization" lays out a sequence for spreading tools like Claude Code through an engineering organization. Start with a focused pilot group. Develop internal expertise. Build the infrastructure that supports success. Then expand deliberately through events like hackathons and through internal champions. For the first step, the article suggests 20-50 developers who already use AI-assisted tools.